Taking a change from specification through rollout is handled by one part of FDE App, a Claude marketplace plugin described as a Forward Deployed Engineer. Its listing says a builder gets Technical Scopes to follow and anything containing AI gets an eval plan. Release gates, plans for rollout and training, and post-go-live checks are also covered. That part is the "scope" component.